**Q: One of our investigators has to know group assignments in order to adjust medication. How is that handled under the NIH-FDA clinical trial protocol template?**

Section 6.3 anticipates this. If a study allows some investigators to remain unblinded, for example so they can adjust medication, the protocol should explain the means of shielding the other investigators. The template also asks you to describe efforts to make the study intervention and the control/placebo as indistinguishable as possible. Measures to prevent unblinding by laboratory measurements should be described if they are used, and the protocol should include plans to manage and report inadvertent unblinding. This template is the one included as an asset of the clinical-trial-protocol skill in Anthropic's anthropics/healthcare GitHub repository.